**When an approved issuer is still refused**

Administrator approval isn't enough for a connector to trust an arbitrary issuer sent from Claude. Two kinds are acceptable: `https://identity.anthropic.com/issuers/<issuer-id>`, with that exact host, and, for workspaces with single sign-on, the issuer URL of their own identity provider account. The issuer must also satisfy the product's admin settings checks and be unregistered by any other customer's workspace. The approver must be a workspace administrator, and the token needs the `ema_issuer:manage` scope. The express admin setup endpoint of Enterprise Managed Auth, on Claude Team and Enterprise plans, repeats these tests for every call.